`client.messages.create` sends a message to Claude from an `AnthropicFoundry` client in `@anthropic-ai/foundry-sdk`, the TypeScript SDK for Microsoft Azure AI Foundry. The call below passes `model`, `max_tokens` and `messages`, and the reply is read from `message.content`. The call is identical under API key authentication and under Azure AD (Microsoft Entra) authentication.

```ts
const message = await client.messages.create({
  model: 'claude-sonnet-5-6',
  max_tokens: 1024,
  messages: [{ role: 'user', content: 'Hello, Claude!' }],
});

console.log(message.content);
```